**I assume the concept guides in the Zoom plugin's build-zoom-rest-api-app skill only explain Server-to-Server OAuth. Is that right?**

No. In the `build-zoom-rest-api-app` skill of the partner-built Zoom plugin (anthropics/knowledge-work-plugins), the Authentication Flows guide covers four OAuth flows: Server-to-Server (S2S), User, PKCE and Device Code. It is also only one of three core concept guides. API Architecture (`concepts/api-architecture.md`) explains REST design, base URLs, regional routing, the `me` keyword, the difference between an ID and a UUID, and time formats. Rate Limiting Strategy (`concepts/rate-limiting-strategy.md`) deals with limits by plan, retry patterns and request queuing. The authentication guide itself is at `concepts/authentication-flows.md`.